Release engineer Hana uses a Claude Code plugin called `deployer`, installed from her company's `acme-tools` marketplace. A deployment went to an unexpected address, and she wants to check which API address she gave the plugin during setup.

The place to look is `pluginConfigs` in her user settings, `~/.claude/settings.json`. Claude Code writes non-sensitive answers from a plugin's `userConfig` dialog there, keyed by plugin ID. For this plugin the ID is `deployer@acme-tools`, the plugin name followed by the marketplace name. An entry that stores the `api_endpoint` option reads:

```json
{
  "pluginConfigs": {
    "deployer@acme-tools": {
      "options": {
        "api_endpoint": "https://api.example.com"
      }
    }
  }
}
```

The string beside `api_endpoint` is the stored answer. A similar entry in the project's `.claude/settings.json` wouldn't explain the behavior, since Claude Code ignores project and local entries for this key.